**`transcript_path` in Claude Code hook input**

`transcript_path` is a common field in the JSON that Claude Code passes to a hook, a handler that runs automatically at a lifecycle event. It gives the path to the conversation JSON. The file can lag behind the session: when a hook fires, the current turn's most recent messages may not be in it yet. A hook that needs the turn's final assistant text should read the `last_assistant_message` field on the `Stop` and `SubagentStop` events.

```json
{ "transcript_path": "/home/user/.claude/projects/.../transcript.jsonl" }
```